**Worked example: one caption, three channels, with Hermoso Social Scheduler**

This example follows the behavior described in the Claude marketplace listing for the Hermoso Social Scheduler plugin, which lets people publish and schedule posts of their own on accounts they own and have connected. The bakery and its announcement are hypothetical.

A bakery owner has connected her Instagram, LinkedIn and Threads accounts. She has written one caption announcing a new bread and wants it to go out on all three.

1. She asks Hermoso to fit the caption to each channel. The listing discloses that when a user makes this request, the fitted version is written by an AI model. The Instagram, LinkedIn and Threads versions she receives are therefore AI-written adaptations of her caption.
2. Each post appears as a preview. According to the listing, a post runs only after the user approves it, so she reads the three versions before anything is published or scheduled.
3. She approves the posts and schedules them. The plugin lets her see what is queued, so she can check the scheduled posts there.
4. Later she decides to alter one of them. The listing applies the same rule to changes as to posts: the change is shown as a preview and runs only after her approval.
5. Once the posts have gone out, she uses the plugin to see which of them performed.